**Planning memo for a project lead: settle the product before asking for an MCP tunnel**

You have confirmed that your Model Context Protocol (MCP) server must stay private and that Claude will reach it through an MCP tunnel, Anthropic's feature for giving Claude a path to servers inside a private network. Before anyone asks for access, write down the answer to one question: in which product will Claude use this server? That answer selects either Claude Platform or Claude Enterprise, and it also determines how you get access.

**If your developers are building the thing that calls Claude.** Apps and agents built with the Messages API or Claude Managed Agents belong to Claude Platform. MCP tunnels are in research preview on Claude Platform, so the first task on the plan is to request access to that preview.

**If your colleagues will simply open claude.ai.** Members of your organization who do their work in claude.ai are served by Claude Enterprise. MCP tunnels are available in that product, and the route to access is your Anthropic account team.

The two routes are easy to mix up when assigning tasks, so record them separately:

- Claude Platform: a research preview access request.
- Claude Enterprise: a request to the Anthropic account team.

Some projects start with one audience and add the other later, such as an internal agent followed by a rollout to staff in claude.ai. In that case, plan on following both routes and setting up a tunnel in each product.